`size_bytes`, `filename` and `id` describe each entry that comes out of `client.files.list()` in the Claude API TypeScript SDK. `size_bytes` holds the file's size in bytes, `filename` holds its name, and `id` holds the file ID, the value placed in `file_id` when a Messages API content block references the file.

```typescript
for await (const f of client.files.list()) {
  console.log(f.id, f.filename, f.size_bytes);
}
```

This belongs to the Files API, which is out of beta: send no beta header and use SDK 0.119.0 or later. It is not available on Amazon Bedrock or Google Vertex AI.